**Someone on our team saved brand voice rules with @Claude a while back, and our terminology has changed since. Can I see what it stored and fix it, or is it locked in?**

It isn't locked in. What Claude Tag has saved to a Slack channel's memory can be checked and corrected. To see the current entries, post this in the channel:

```text
@Claude what do you remember about this channel?
```

Find the rule that's out of date and tell Claude to update that entry with the new wording. The fix matters because Claude Tag follows saved tone and terminology rules in every later draft in the channel. Keep the replacement short, since long entries crowd out the rest.